Anthropic Interviewer, the research survey tool on Claude Free, Pro and Max, may lead to a follow-up email for people who completed sessions in December 2025. Anthropic may send one such email to share the published findings from each research interview a person takes part in. The email is something Anthropic may send, not a guaranteed message, and its purpose is to pass along the findings that were published from that interview.